The spot right after a conversation summary looks natural for restating lost instructions, but a system message there breaks the thinking of the turns that were kept. Those turns have to follow the summary directly. Instructions and tool changes that stopped applying belong later: after the kept turns comes the new `user` turn, and the `role: "system"` message goes immediately behind it and is never moved afterward. This placement applies to the first request that adopts a `compaction` block, the summary from on-demand compaction in the Claude API (beta `compact-2026-09-04`).